Claude Code won't resume a session into a git worktree (its isolated checkout) that lives at a network path, so such a worktree needs to be recreated somewhere local. Check folder access before doing that: when some folder along the worktree's path can't be opened, regaining access to it is the fix. Both recoveries belong to the Claude Code worktree message containing the words `its recorded path`.